**Users paste huge documents into my Rust app. Can I measure a Claude request's size in tokens without pulling in a tokenizer crate?**

You can, since the Anthropic Rust SDK (beta) has a token-counting call on the messages client. Convert the `MessageCreateParams` you have already built with `MessageCountTokensParams::from(&params)`, then pass the result to `count_tokens`:

```rust
let count = client
    .messages()
    .count_tokens(MessageCountTokensParams::from(&params))
    .await?;
```

In this snippet `client` is an `anthropic::Client`, for example from `Client::from_env()?`. The conversion takes a reference to `params`, so the same params remain available for `client.messages().create(&params).await?` once you have looked at the count and decided to send the request.